A board-game café's developer wants a rules referee that players can question from their table. His first instinct is to send the model name and instructions with each new conversation, with nothing set up beforehand, and to rebuild everything whenever a new game joins the shelf.

Claude Managed Agents works differently. The agent is a persistent, versioned resource and not a per-run parameter. It holds `model`, `system` and `tools`, and every flow starts by creating it with `POST /v1/agents`. A session, the stateful interaction created at `/v1/sessions`, references that agent by ID, so no session can start until an agent exists. A session can override those settings, but for that session only.

When the café adds a game, the developer updates the existing agent in place and keeps its ID. Recreating it would leave orphaned agent objects and defeat the versioning model.